Priya's property-listing generator is moving clouds. It reached Claude Sonnet 5.5 through Google Cloud, the company is consolidating on AWS, and she plans to carry the config line naming the model across unchanged.

Whether that works depends on which AWS route she takes, because the model ID varies by platform:

| Route | ID for Claude Sonnet 5.5 |
| :-- | :-- |
| Claude Platform on AWS | `claude-sonnet-5-5` |
| Amazon Bedrock | `anthropic.claude-sonnet-5-5` |
| Amazon Bedrock (bedrock-runtime) | `global.anthropic.claude-sonnet-5-5` |

Her current value, `claude-sonnet-5-5`, is the ID on Claude Models on Google Cloud in both its Google managed and Anthropic managed forms, and also on the Claude API and Microsoft Foundry. Choosing Claude Platform on AWS lets her keep it as is. Either Bedrock route requires the prefixed form, with `global.` added in front for bedrock-runtime.